# Reference Card: Claude API Stream Error Events by SDK Language

An *error event* is how the Claude API reports a failure once a streaming response is under way. The HTTP 200 has already gone out, so the error arrives inside the stream, and the SDK makes no retry of the request.

Whatever went wrong, each SDK delivers error events as a single general type. An event may also include an error code, a more specific identifier that is read through an accessor. The names below apply to the latest SDK versions.

| SDK | Type to catch | Error code accessor |
|---|---|---|
| Python | `APIStatusError` | `error_code` |
| TypeScript | `APIError` | `errorCode` |
| C# | `AnthropicSseException` | `ErrorCode` |
| Java | `SseException` | `errorCode().orElse(null)` |
| PHP | `APIStatusException` | `getErrorCode()` |
| Go | `*anthropic.Error` | `ErrorCode()` |
| Rust | `StreamError::Event` | `error_code()` |

**What not to branch on.** The status attached to an error event is either the stream's 200 or absent. A handler written for one HTTP status never sees the event, and neither does a handler for one error code's class.

**What to branch on.** Catch the general type and inspect `error.type`, for example `overloaded_error`.

**Comparing codes.** When a specific code matters, compare the accessor's value with it. The monthly spend cap code is written this way:

- As a string: `"enforced_spend_limit_reached"`
- In Ruby: `:enforced_spend_limit_reached`
- In Go: `anthropic.ErrorCodeEnforcedSpendLimitReached`
- In Rust: `ErrorCode::EnforcedSpendLimitReached`

The code is optional, so a handler also needs a path for events that carry none.